**Signing in through Google or GitHub Actions? Review the issuer entry**

Say your team reaches self-hosted Claude Managed Agents with GitHub Actions tokens. Other organizations get tokens from that same provider address, and those tokens are valid. Google works the same way. What separates your people from strangers is the set of `roles` entries, so an upgrade from 0.17.0 or earlier calls for bringing the issuer entry in line with the rules for shared providers. Don't lean on the new release's startup check, which detects only some unsafe entries. The sign of this setup is one `issuer_url` across all customers.